`incognitoChatsEnabled` is a boolean managed-configuration key in Claude Desktop on 3P, named "Allow incognito chats" and available since version 20.10192.0. It is off unless set to `true`. When on, users can start incognito chats, which stay out of their history, memory, and search. The model provider still gets what any chat sends. The organization's telemetry collector gets nothing of incognito chats, and a chat on the user's computer leaves the organization no record.